**`tools/call` ids across an MCP sampling-with-tools exchange**

`tools/call` is sent three times by the client in the example flow of Model Context Protocol (MCP) sampling with tools, each time under a new id. The server answers id 1 with an `InputRequiredResult` holding a `sampling/createMessage` request for an LLM generation. Id 2 returns the LLM's `tool_use` response (its tool requests). The server runs the tools and sends a second `InputRequiredResult`, and id 3 returns the final response. The client must have declared `sampling.tools`. This describes protocol version `2026-07-28`, which deprecates sampling; new implementations SHOULD NOT adopt it.